**Q: My `issue_refund` tool is fully specified before the chat begins, but Claude shouldn't be offered it until later. Inline definition or something else?**

Declare it up front. In the Claude Messages API, a tool known at the first request belongs in `tools`. Set `defer_loading: true` to withhold it, then surface it with a `tool_addition` reference:

```json
{
  "role": "system",
  "content": [
    {
      "type": "tool_addition",
      "tool": { "type": "tool_reference", "name": "issue_refund" }
    }
  ]
}
```

Mid-conversation tool changes are in beta, and the `inline-tools-2026-09-15` header enables this. The same header lets a block carry a full `tool_definition`, but reserve that for tools that are unknown at the first request or that change later. Keep at least one non-deferred tool in `tools` alongside the deferred one.